**`messages.create()` takes a `compaction` param, so I can just put the same param in my `toolRunner()` call, right?**

You can't. The Anthropic TypeScript SDK's beta tool runner doesn't allow the `compaction` param to be set on it. A runner sends a series of requests in a loop, and with that param in place every one of those requests would compact the conversation again.

Compaction, which replaces messages with a summary of them, has its own method on the runner. Pass `betas: ['compact-2026-09-04']` to `anthropic.beta.messages.toolRunner()`, and then ask for a compaction at the moment you want one:

```ts
runner.compactBeforeNextTurn();
```

The method accepts the same config as the `compaction` param, so any options you meant to set there can go in this call.